The Oracle AI Data Platform Workbench Engineer Agent, Oracle's plugin for Claude Code, runs via the official Oracle `aidp` CLI. A CLI is a command-line interface, and the name `aidp` matches AIDP, the abbreviation for Oracle AI Data Platform. This command-line tool is what the plugin's 37-skill agent runs through when it operates the platform's Spark/Delta lakehouse in natural language.